**Q: My cleanup script calls `client.Organization.Workspaces.Delete` with the Anthropic Go SDK and it won't compile. Did I get the name wrong?**

That method does not exist. The `client.Organization.Workspaces` service in the Anthropic Go SDK (anthropic-sdk-go) has five methods: `New`, `Get`, `Update`, `List` and `Archive`. With no `Delete` available, the method for retiring a workspace is `Archive`. It takes a `context.Context` and the workspace ID as a string, with no params struct. It sends POST /v1/organizations/workspaces/{workspace_id}/archive rather than a DELETE request, and it returns `(*anthropic.Workspace, error)`.

```go
workspace, err := client.Organization.Workspaces.Archive(ctx, workspaceID)
if err != nil {
	return err
}
```